**Q: Once SharedArrayBuffer is turned on, virtual backgrounds should work for everyone in the Zoom web SDK, Safari included. Correct?**

A: Not correct: Safari users won't have the feature. For virtual backgrounds in the Zoom Meeting SDK for Web, the browser-support reference in the Zoom plugin for Claude (anthropics/knowledge-work-plugins) recommends two things together. Require Chrome, Edge or Firefox, on desktop only, and make sure SharedArrayBuffer is enabled, which means turning on the COOP/COEP headers. Enabling SharedArrayBuffer covers only the second recommendation. The reference lists virtual backgrounds as unsupported on Safari and also on mobile browsers, both iOS and Android, so those users need another browser or device.